`safeguard_results` is the response field that an LLM gateway has to keep so that the results of auto mode's server-side checks reach Claude Code. Keeping it is part of a wider expectation. Where the upstream accepts the format that the gateway receives, Claude Code expects requests and responses to pass through unchanged, which means the gateway returns responses and streaming events with no fields dropped and no tool-use IDs rewritten.